A chess coaching site's game-annotation worker, written in Python, stays up on EC2 for days. It fetches an AWS identity token once at startup, and the author is sketching a timer to replace it.

The Anthropic Python SDK handles this through Workload Identity Federation (WIF), which exchanges an AWS-signed token for Claude API access. `WorkloadIdentityCredentials` goes to the client as `credentials`. Its `identity_token_provider` receives the function itself, uncalled, so the SDK calls AWS STS again on each refresh.

```python
import os

import anthropic
import boto3
from anthropic import WorkloadIdentityCredentials


def get_sts_web_identity_token() -> str:
    sts = boto3.client("sts", region_name="us-east-1")
    resp = sts.get_web_identity_token(
        Audience=["https://api.anthropic.com"],
        SigningAlgorithm="RS256",
        DurationSeconds=300,
    )
    return resp["WebIdentityToken"]


client = anthropic.Anthropic(
    credentials=WorkloadIdentityCredentials(
        identity_token_provider=get_sts_web_identity_token,
        federation_rule_id=os.environ["ANTHROPIC_FEDERATION_RULE_ID"],
        organization_id=os.environ["ANTHROPIC_ORGANIZATION_ID"],
        service_account_id=os.environ["ANTHROPIC_SERVICE_ACCOUNT_ID"],
        workspace_id=os.environ.get("ANTHROPIC_WORKSPACE_ID"),
    ),
)
```

The provider function returns the token as a `str`. The other four arguments identify the federation rule, the organization, the Anthropic service account and the workspace.